**Q: We already run RAG over our incident reports, so it should handle "which vendors are connected to this incident", right? The answers keep coming back incomplete.**

RAG retrieval won't chain facts for you, and that kind of question depends on chaining. When the answer is spread across many unstructured documents and no single one contains it, the Claude Cookbook guide "Knowledge graph construction with Claude" recommends a knowledge graph. Entities become nodes, and typed relations between them become edges. A question that needs several reasoning steps, called multi-hop reasoning, then turns into graph traversal: you follow edges from one node to the next. Your vendor question is one of the guide's two motivating examples. The other is "who works with people who worked on project X".